**Q: Someone told me Box shipped document creation in its agent in roughly a month. Is that accurate?**

Yes. According to Anthropic's Box case study, Box went from concept to customer-facing document creation in weeks, or about a month, by using the Claude Skills API instead of building document generation in-house. The case study says this saved months of development time and that the timeline wouldn't have been possible if Box had built from scratch. The time that didn't go into infrastructure went into making the Box Agent, Box's AI agent, actively useful inside the enterprise.